**New coding sessions that open in Auto mode**

A developer in a Claude for Government organization may find that a fresh Code session, or a fresh interactive command-line session, is already in Auto mode without having picked it. That happens on Claude Desktop from version 2.9939.2 and on the Claude Code command-line tool from version 2.1.283, provided the model supports the mode and nobody chose a different one. The trigger is the Config page's **Auto mode** setting being set to **Allowed**.